Angel Wang is Partnerships Lead at Solve Intelligence, a company that builds AI for every stage of a patent's life and uses Claude in its product. In Anthropic's case study of the company, Wang said: "There is zero margin for error in the patent world, so we need to have extremely high trust in Claude to perform. And Claude delivers."